**Q: Is there a file size where Claude for M365 suddenly stops working? I'd like to stay just under it.**

No such sharp threshold exists. The risk rises steadily as files get larger. Claude for M365 sessions with larger files run longer, and they more often end with a step that never finished, which is how Claude for M365 detects an Office crash, a force quit, or a reload. There are directional bands to use as guides. Excel workbooks under 1 million total used cells across all sheets and PowerPoint decks under 100 slides work well, while workbooks over 5 million cells and decks of 200 or more slides are use at your own risk.